Each Monday, a restaurant group's office manager, Aiko, runs a script that posts a page called "Weekly Specials" to the kitchen team's area in Confluence Cloud. It worked the first week. On the second Monday the request failed with a `400` and this message:

```
A page with this title already exists
```

Nothing in her script broke. Confluence page titles are unique per space, a rule recorded in the endpoint reference of the confluence-api skill in Anthropic's claude-tag-plugins repository. Creating a page with a title that already exists in the space returns that error.

Aiko has two ways forward. She can give each new page a distinct title, for instance by adding the date, and keep using `POST /api/v2/pages`. Or she can update the existing page with `PUT /api/v2/pages/{id}`, sending a `version.number` one greater than the version she read.